An event coordinator in Osaka was booking a morning train for her managing director, who wanted to be seated for the first talk after breakfast at a Claude event in Tokyo. She needed to know when it started, where it was and who was speaking.

The agenda for Code w/ Claude 2026 Tokyo settled all three points. The Community general session was scheduled for 09:30–09:45 Japan Standard Time (JST). It was assigned to the Founder stage, one of the event's two named stages, and the listed speaker was Boris Cherny of Anthropic.

The slot lasted only fifteen minutes, so a late arrival could have missed it entirely. Check-in and breakfast ran from 08:30 to 09:30, directly beforehand. The coordinator therefore chose a train that left her director time to check in before 09:30 JST and walk to the Founder stage.